**A `400` that names `thinking` or `adaptive`**

If Claude Code, working through an LLM gateway, gets a `400` that mentions the `thinking` field or the `adaptive` tag, the upstream model build does not accept the adaptive reasoning request `thinking: {"type": "adaptive"}`. Upgrading the upstream resolves it. Developers using Claude Opus 4.6 or Claude Sonnet 4.6 have a second route that needs no upgrade, which is setting this environment variable:

```bash
CLAUDE_CODE_DISABLE_ADAPTIVE_THINKING=1
```